**Choosing how hard a demand letter pushes and who signs it**

Whether a demand letter should be measured, assertive or aggressive turns on three things: the parties' relationship, the amount at stake and the likelihood of litigation. The signature might belong to the user, the client, the GC, or instructed solicitor/counsel. Earlier demand correspondence in the matter file, where it exists, has already set the register and should be read. Claude is told to ask about these points and not guess at them by the posture step of `demand-draft`, a skill in the litigation-legal plugin from Anthropic's claude-for-legal repository.